**Q: If I add a lot of skills to Claude Code, won't all that text eat my context window?**

It won't, because the full text isn't loaded up front. At first Claude Code loads just the `name` and `description` of each skill, the two fields in the frontmatter of its `SKILL.md` file. The skill itself loads on demand, once it matches your request. Suppose you have a skill containing a PR review checklist. While you spend a session debugging, the checklist stays out of context, since it has nothing to do with that work. When you actually ask Claude for a review, the skill loads. CLAUDE.md behaves differently, as it is loaded into every conversation.